**Is there a Claude plugin for running email marketing in Poptin?**

Yes. The Claude marketplace on claude.com lists a plugin called Email Campaigns & Newsletters - Poptin. With it, a user can draft email marketing campaigns and analyze them, send test emails, and control campaigns in Poptin by sending, scheduling, pausing, resuming or deleting them. The listing summarizes it this way: "Draft and analyze email marketing campaigns, send test emails, and send, schedule, pause, resume, or delete campaigns in Poptin." The listing page carries an Add to Claude button for the plugin.